Three terminal windows sit side by side on Mei's monitor. She freelances for several clients, and twice this week she typed a request meant for the bakery's website into the window for the law firm's intranet. She wants to tell her Claude Code sessions apart at a glance.

Claude Code 2.1.75 added two aids for this, both on the prompt bar, the area where she types. The first is the `/color` command, added for all users, which sets a prompt-bar color for the session. The second concerns `/rename`: from 2.1.75, when a session is renamed with that command, its name is displayed on the prompt bar.

Mei can run `/color` in each window to give it a different color, then use `/rename` to label each session with the client's name, so that both the color and the name appear where she is typing.